**Two conversations, two running simulators**

Priya maintains a recipe app. She has Claude fixing a search bug in one conversation and restyling the settings screen in another, and she worries that both builds will land on the same simulated iPhone.

Claude Code Desktop handles this for parallel sessions that use its iOS Simulator pane. If her prompt doesn't name a simulator, Claude picks a running one that no other session is using. That skipping requires Claude Desktop v18.35363.0 or later. The separation is temporary: once Claude finishes responding in one session, another session can install its build on that same simulator.

The pane is in public beta on macOS for Pro, Max, Ultra, Team, and Enterprise plans, except Enterprise organizations with a HIPAA configuration enabled. It isn't available through a third-party provider.